**Only pattern checks from the security-guidance plugin**

*Question:* Claude Code, security-guidance plugin, valid git repo. Pattern checks run. End-of-turn and commit reviews don't. Auth problem?

*Answer:* That is a plausible cause. The end-of-turn review and the commit review are model-backed, meaning that each one makes its own model calls. If the Claude Code session has no Anthropic authentication and also has no third-party provider configured (Amazon Bedrock and Google Cloud's Agent Platform are examples of such providers), the plugin skips both reviews. The per-edit pattern check makes no model call, so it is the only layer left running.

Make sure the session has one or the other. On a third-party provider, the model-backed reviews also need Python 3.10 or later and a successful Claude Agent SDK install. Check `~/.claude/security/log.txt` for diagnostics.